A landscaping contractor once signed off on a quote that turned out too low, and she had to absorb the loss. Before she lets an AI assistant draft her bids, she wants to know whether anyone has thought about how such drafts go wrong.

Anthropic's Small Business plugin, kept in the GitHub repository anthropics/knowledge-work-plugins, includes a skill called proposal-builder. That skill has a reference file at `small-business/skills/proposal-builder/reference/gotchas.md`, which catalogs "failure modes that lose money or lose the job." Its premise is that proposals are binding documents, so a mistake in one has a dollar value attached. Most entries explain why the mistake matters and contrast a bad approach with a good one. The topics include quantities guessed from photos, invented rates, unwritten assumptions, weakened deposits and sending without explicit approval. Anthropic's README for the plugin adds that the owner should review all outputs before use.